**Q: I've got older Zoom Apps code that passes `participantId` when placing someone's video. That's still the parameter to use in immersive mode, isn't it?**

No. According to the Zoom plugin's immersive-mode guide in Anthropic's knowledge-work-plugins repository, `participantId` is deprecated, and `participantUUID` should be used instead. The Zoom Apps SDK method `drawParticipant` positions a participant's video feed, and the UUID comes from `getMeetingParticipants()`. The call also takes `x`, `y`, `width`, `height`, `zIndex` and an optional `cutout`, the shape of the video, which overrides the default. In immersive mode, any participant can be drawn.

```javascript
const { participants } = await zoomSdk.getMeetingParticipants();

await zoomSdk.drawParticipant({
  participantUUID: participants[0].participantUUID,
  x: 50, y: 100,
  width: 500, height: 400,
  zIndex: 1,
  cutout: 'person'  // Override default if needed
});
```